**Zero data retention confirmation for Claude Opus 5.5 on Agent Platform**

Confirming zero data retention for Claude Opus 5.5 with Claude Code on Google Cloud's Agent Platform (formerly Vertex AI) takes four ordered steps:

1. With Cyber Verification Program access, ask your account team before changing either setting.
2. Turn off data sharing and **Enable advanced AI capabilities** in every location you use, for Opus 5.5 and any other model your sessions use, such as auto mode's classifier model.
3. Have your Anthropic account team confirm zero data retention for those models.
4. Set the model to `claude-opus-5-5`.

Stay on it until the account team confirms Claude Opus 5.6 can run with zero data retention in your project.